**Q: What states can a connector request be in? I'm writing a switch statement against the Claude platform's beta Connector Requests API and want every case.**

There are three. A Connector Request, the organization's record of members asking for a directory connector, has a status typed `BetaConnectorRequestStatus`. Its value is one of these strings:

```
BetaConnectorRequestStatus = "approved" or "denied" or "pending"
```

Your switch therefore needs branches for `"approved"`, `"denied"` and `"pending"`, all written in lowercase. The type defines no other value. In particular, `"blocked"` is not among the statuses, even though the API's deny endpoint can also block a connector when used with `block`.